A `web_fetch` entry in the `tools` array is what enables web fetch for a Claude Messages API request. The same entry carries the tool's configuration, including `max_uses`, `citations`, `max_content_tokens` and domain lists. This entry uses the basic version, `web_fetch_20250910`, sets `max_uses` to 5 and turns citations on:

```json
{
  "tools": [
    {
      "type": "web_fetch_20250910",
      "name": "web_fetch",
      "max_uses": 5,
      "citations": { "enabled": true }
    }
  ]
}
```